# Questions about controlling auto memory in Claude Code

Auto memory holds the notes that Claude writes for itself so that knowledge carries across Claude Code sessions.

**Can I disable it for one project only?**
Yes, for that project's local sessions. Add this to the project settings file that those sessions load:

```json
{
  "autoMemoryEnabled": false
}
```

**Is there an environment variable?**
Setting `CLAUDE_CODE_DISABLE_AUTO_MEMORY=1` disables auto memory in local sessions.

**Does the toggle in `/memory` always work both ways?**
No. In a background session, or one launched by another Claude Code session (Claude running `claude` through its Bash tool, for instance), it can only turn auto memory off. It then shows `off · can't be turned on here; use a session started outside Claude Code`. Start `claude` directly in your terminal and use the toggle there.

**How do I move the files?**
Set `autoMemoryDirectory` in `settings.json` to an absolute path or a path starting with `~/`, such as `"~/my-custom-memory-dir"`. User, project, local, policy, and `--settings` scopes all work.

**Why was the directory in my project settings not used?**
A value in `.claude/settings.json` or `.claude/settings.local.json` falls under the workspace trust rule that governs hooks in settings files. Also, with `permissions.blockReadsOutsideWorkingDirectories` on, Claude Code loads no auto memory from a directory picked by a repository-supplied settings file, wherever it is located.

**Can different repositories share one memory directory?**
Set `CLAUDE_CODE_PROJECT_DIR_NAME` beside `CLAUDE_CONFIG_DIR`. That name becomes the project directory under `<config dir>/projects/` for any repository you launch in, so projects using that config directory share auto memory. This needs v2.1.234 or later.